# Timeline of a log search run from Claude's code

This walkthrough follows one request to Claude Opus 4.8 on the Claude API, using programmatic tool calling with the `code_execution_20260120` code execution tool. The user asks which of 12 services logged the most timeouts, and the application offers a `fetch_logs` tool.

**Step 1: the script.** Claude writes code that runs in the code execution container. The 12 fetches are similar operations, so they should be batched into one code execution where possible.

**Step 2: the pause.** The code calls `fetch_logs`, and the API returns a paused response with an `expires_at` timestamp. That timestamp is not the deadline, because it falls after the call times out. The code stops waiting for a result after about 4 minutes.

**Step 3: the reply.** The application answers as soon as it can, in a message containing only `tool_result` blocks. The content is string data that Claude's code can deserialize, in the format that the tool description documents. If the log store is slow, faster tool execution is the fix to consider.

**Step 4: the remaining calls.** The script continues with the other services. The model is not re-sampled between tool calls inside this code execution, which is where the latency benefit comes from.

**Step 5: the reduction.** Thousands of log lines now sit in the container. Claude's code filters them to timeout entries and aggregates a count per service, or writes the raw lines to files.

**Step 6: the output.** Only the final output, a short ranking, enters the context window. The log lines themselves never do.